Reviewing a teammate's screen share, a senior developer at an event-ticketing service sees the AWS KMS wizard with only the two visible choices checked and a collapsed panel nobody has opened. The key is meant to encrypt data for their seating-help assistant's workspace.

A customer-managed encryption key (CMEK) for Claude Platform on AWS needs four settings in the **Configure key** step of the Create key wizard, and half of them sit in that panel:

| Setting | Value |
| --- | --- |
| Key type | Symmetric |
| Key usage | Encrypt and decrypt |
| Advanced options > Key material origin | KMS |
| Advanced options > Regionality | Single-Region key |

The teammate should expand **Advanced options**, confirm both values there, and then click **Next**. Regionality matters later in the Claude Console, where Anthropic rejects multi-Region keys.